**Why a ready MCP process or extension proposal may still wait**

A process or extension proposal for the Model Context Protocol (MCP) can be complete and still be delayed if it is ready while Core Maintainer review is closed. All proposal types share one scheduled review window, a trade-off accepted for simpler scheduling. In the meantime, contributors can keep developing the work in a Working Group and use optional pre-review to be prepared when the window next opens. The shared window comes from SEP-3398, the Release Cycle Updates proposal, which was accepted on 2026-10-14.